**Q: How does the review differ when I'm answering an RFP instead of quoting a customer directly?**

For a response to an RFP (request for proposal), the proposal-builder skill in Anthropic's Small Business plugin uses a variant of its output template in which compliance leads. A "Compliance check" section sits just below the price, because, in the template's words, "a perfect price on a non-compliant submission loses."

The made-up example is a county HVAC maintenance bid at USD 84,000/yr. It ticks off insurance (a USD 2M umbrella), a current license and 3 references, then warns that prevailing wage applies, priced about 22% over standard labor, and asks the owner to confirm. It also notes the due date (Aug 8, 2 pm), the submission method (county portal) and the page limit (15, with the draft at 12).